**`--dangerously-skip-sandbox` in Claude Science remote control**

The `--dangerously-skip-sandbox` flag turns off the Claude Science sandbox on a remote-control machine, so code can do anything you can there. It doesn't apply over SSH, and Team and Enterprise Owners can block it. Disconnect first with Ctrl+C, or use the first command below for a background connection, then run the other two:

```bash
~/.local/bin/claude remote-control --only-plugins claude-science --stop
~/.local/bin/claude update
~/.local/bin/claude remote-control --only-plugins claude-science --dangerously-skip-sandbox
```

Accept the warning, sign in with the same Claude account, answer the questions, and connect from **Add compute** in a new chat. Repeating the steps without the flag restores the sandbox, though code already started may keep running.